If Claude Code metrics and events arrive in your OpenTelemetry backend without `app.version`, `app.entrypoint`, or any `vcs.*` repository identity attribute, that is the default behavior: these attributes stay off until you opt in. The version attribute appears once `OTEL_METRICS_INCLUDE_VERSION` is `true`, and the entrypoint attribute once `OTEL_METRICS_INCLUDE_ENTRYPOINT` is `true`. Repository identity needs Claude Code v2.1.269 or later together with `OTEL_METRICS_INCLUDE_REPOSITORY` set to `true`. Left unset, each of these cardinality controls has the value `false`.